**Warehouse schema for the `actor` object**

*Designing a table for Claude Code Analytics API records. Is one non-null `email` column enough to identify who did the work?*

No. The `actor` field, which names the user or API key behind the activity, has two forms, and the authentication method decides which you get. People who authenticate through OAuth, the most common case, appear as `user_actor` with an `email_address`. Those who authenticate with an API key appear as `api_actor` with an `api_key_name`.

Store the type alongside an identifier. In Python:

```python
actor = record["actor"]
if actor["type"] == "user_actor":
    actor_id = actor["email_address"]
else:
    actor_id = actor["api_key_name"]
row = (actor["type"], actor_id)
```

Don't make actor plus date a unique key, since one actor can have several records for the same day.